Opening an Amazon S3 bucket that was supposedly retired, an engineer at a music practice app finds it still full of objects. He had assumed that disconnecting it from Claude Platform would empty it.

Nothing went wrong. The bucket served as customer-owned storage for Enterprise Frontier Safeguards (EFS, in beta), and ending its use leaves existing data in place. What happens next depends on the kind of data:

* **Transcripts and Safety Cases** that were already written remain until the bucket's lifecycle rules expire them.
* **Sealed Safety Data**, written under `slab/` or `safeguards-data/slab/`, remains even after Anthropic's access is removed. It stays until the app's team deletes it.

Timing matters before any cleanup. While the bucket shows as **Draining**, the status of a bucket that a workspace once used, the team keeps the bucket, its versioning, its lifecycle rules, its KMS key, and its IAM roles.